**Q: Beginner question: which package do I import `callTool` and `approvedByUser` from for the Claude Managed Agents reference loop in TypeScript?**

Neither is an import, because you write both. `callTool` executes your custom tool and returns its text, and `approvedByUser` asks your user whether the call may run. The reference custom tool loop passes each of them three arguments: the tool name, the input and an `AbortSignal`.

```typescript
const approved = await approvedByUser(call.name, call.input, signal);
text = await callTool(call.name, call.input, signal);
```

Both functions should stop when the signal aborts, so close the prompt or halt the tool's work at that point. The simpler streaming loop calls two-argument versions, `callTool(name, input)` and `approvedByUser(name, input)`, which need the signal added before reuse here.